New to a clinical development group, a project planner blocks out two days for checking a study plan before it moves forward, and a colleague tells him that is far too little. Anthropic's "Enterprise AI Transformation Guide for Life Sciences" supports the colleague. It says that reviewing clinical trial protocols against regulatory guidance, eligibility criteria and endpoint definitions can take weeks and several specialist reviewers. The guide cites that burden when it recommends clinical trial protocol analysis as a first AI pilot. In such a pilot, it says, Claude ingests full protocols, cross-references them against guidance, flags inconsistencies and produces structured summaries with cited protocol sections, and a human validates every finding.